**Q: In the Zoom plugin's RTMS handshake example, I read `media_type: 9` as audio plus transcript. Is that so? And what is the signature made from?**

Yes. In the Zoom plugin for Claude, the signaling handshake for RTMS (Zoom's media streaming over WebSockets) sets `media_type: 9`, which requests audio (1) plus transcript (8). The signature in that handshake is generated from four inputs: the client ID, the meeting UUID or session ID, the `rtms_stream_id` from the webhook, and the client secret. Meetings and webinars supply `meeting_uuid` as the ID, and Video SDK sessions supply `session_id`:

```javascript
const idValue = payload.meeting_uuid || payload.session_id;

const signature = generateSignature(
  CLIENT_ID, 
  idValue, 
  payload.rtms_stream_id, 
  CLIENT_SECRET
);
```